**Does the Apollo.io connector for Claude help after prospecting, once deals are actually in progress?**

It does. Under the phrase "Keep your pipeline moving," Apollo's listing in the Claude marketplace names three kinds of pipeline work, the pipeline being the set of sales opportunities underway. Users can create and search deals, log phone calls, and manage tasks. A sales rep who has just finished a call could use the connector from Claude to log that phone call, look up an existing deal or create a new one, and manage the tasks that come next. These functions sit alongside the connector's lead search, enrichment, and email sequence features.